The `matter-close` skill in claude-for-legal's litigation-legal plugin, published by Anthropic, includes a confirmation step ahead of any write. Claude is told to show the user two things first: the full close entry and the YAML changes. The close entry is the final record appended to the matter's `history.md`. The YAML changes are the updates to the matter's row in `_log.yaml`, the matter log, such as `status: closed` and the added `closed` and `outcome` fields.